A property-management company is building a tenant-request assistant. Its developer sketched a design in which every new conversation carries the model name, the house rules and the tool list, and now wonders where those settings belong.

In Claude Managed Agents (beta, header `anthropic-beta: managed-agents-2026-04-01`), the work begins with creating an agent. `model`, `system`, `tools`, `mcp_servers` and `skills` sit at the top level of the CreateAgent body, next to `name`, `description`, `multiagent` and `metadata`. Sessions then point at that agent by ID. The configuration fields live on the agent and not on the session, unless the session uses the `agent_with_overrides` form of its `agent` field for session-local changes.

In the Python SDK, which adds the beta header automatically:

```python
agent = client.beta.agents.create(
    name="Tenant request handler",
    model="claude-opus-5-6",
    description="Sorts and answers maintenance requests",
    system="You triage tenant maintenance requests by urgency.",
    tools=[{"type": "agent_toolset_20260401"}],
)
```